A developer at a logistics company wants a script that controls how Claude behaves in the company's Slack channels, so that dispatch teams don't depend on someone clicking through admin pages. Before writing it, she needs to know whether her company can use such an interface and what stage it is at.

The Claude Tag API on Claude Platform fits this job: it reads and updates Claude's settings for Slack channels and workspaces. Two conditions apply. First, the Claude Tag API is available to Claude Enterprise organizations only, so her company has to be one. Second, the API is in beta, and its beta header value is:

```
experimental-claude-tag-2026-10-21
```

If the logistics company is a Claude Enterprise organization, her script uses that exact value as the beta header when it calls the Claude Tag API.